**Getting every customer's tokens into the new workspace**

Customers move to a Linked billing app's new default workspace by two routes after the change has taken effect. For those with a refresh token, the back end refreshes their OAuth tokens. Those without one approve again with the same scope, meaning they repeat the original approval with their existing user profile and aren't unlinked. In this beta feature of Claude Platform OAuth, the optional final step is archiving the earlier workspace. Doing it any sooner revokes the tokens of its customers.